# SEP-990: questions and answers

**What is SEP-990?**
It is a Standards Track proposal for the Model Context Protocol (MCP) with the title "Enable enterprise IdP policy controls during MCP OAuth flows". IdP means identity provider.

**Who wrote it, and when?**
The author is Aaron Parecki, and the creation date is 2025-06-04. The associated pull request is #646. The proposal has no sponsor.

**What is its status?**
SEP-990 is Final.

**Does Final mean that it describes the protocol as it stands now?**
No. The proposal is preserved to record the design in the form in which it was accepted, and later protocol changes are not reflected in it. For requirements that are authoritative, implementers consult the current MCP specification along with its changelog.

**Which parties does its authorization flow involve?**
There are five:

- the browser
- the MCP client
- the MCP authorization server
- the MCP resource server
- the enterprise identity provider

The authorization server and the resource server are listed as distinct participants, and the IdP is separate from both.

**Had anyone implemented the design?**
On the question of testing, SEP-990 pointed to an end-to-end implementation at https://github.com/oktadev/okta-cross-app-access-mcp. It also reported MCP implementations in progress with some partners. Because the proposal is a historical record, that report describes the situation when it was written.